Sometimes an application needs the size of a prompt ahead of time, before sending it to Claude for a reply. The `usage` property of a response only reports tokens for a request that has already run. For an advance count, the Anthropic Python SDK offers `client.messages.count_tokens`, whose result is read through `count.input_tokens`:

```python
count = client.messages.count_tokens(
    model="claude-opus-5-6",
    messages=[{"role": "user", "content": "Hello, world"}],
)
print(count.input_tokens)
```

The variable `client` is an `Anthropic` client instance, and the call names the model along with the messages to be measured.